**The destination check in deposition-prep**

The destination check is a step that the deposition-prep skill in Anthropic's litigation-legal plugin tells Claude to run before producing output. If the user has named a destination, such as a channel, a distribution list, a counterparty or "everyone", Claude asks whether it sits inside the privilege circle, meaning the group within which the protection holds. The skill lists destinations that waive the protection: public channels, company-wide lists, the counterparty or opposing counsel, vendors, and clients (for work product).